# Session metadata in the Python Agent SDK: the `SDKSessionInfo` record

The Python Agent SDK (`claude_agent_sdk`) describes each past session with an `SDKSessionInfo` object, and `list_sessions()` returns a list of them. The record has ten properties. Three always carry a value: `session_id` (`str`, the unique identifier), `summary` (`str`) and `last_modified` (`int`). The other seven are typed to allow `None`: `file_size`, `custom_title`, `first_prompt`, `git_branch`, `cwd`, `tag` and `created_at`.

**Titles.** Two properties name a session. `summary` is the display title, drawn from the custom title, the most recent prompt, an auto-generated summary, or the first prompt. `custom_title` is narrower: it holds the title the user set, or the auto-generated title when the user has set none. A value in `custom_title` therefore does not prove that a person chose it.

**Time and size.** Both `created_at` and `last_modified` count milliseconds since epoch, so divide by 1,000 before passing them to a Python function that expects seconds. `file_size` measures the session file in bytes and is `None` for remote storage backends.

**Context.** The remaining properties say what the session was about and where it ran. `first_prompt` is the first meaningful user prompt. `git_branch` records the Git branch at the end of the session, not at its start. `cwd` is the session's working directory, and `tag` is a user-set label applied with `tag_session()`.

```python
from datetime import datetime
from claude_agent_sdk import list_sessions

for s in list_sessions(limit=5):
    modified = datetime.fromtimestamp(s.last_modified / 1000)
    print(s.summary, modified, s.git_branch, s.cwd, s.tag)
```